**Q: I heard Anthropic's course for creatives has a way of describing what makes art valuable. What are the categories?**

That tool is the Creative Value Lens, the first analytical tool taught in the Claude Academy course "AI Fluency for creative work". It names three kinds of value that creative work produces:

- Creative Expression
- Human Connection
- Distinctiveness

The course examines each of these dimensions and then looks at how they interact with one another. It also takes up authenticity and how that relates to the value of creative work. By the end, you should be able to analyze any creative work through this lens.